Tom directs a community food bank, and his development assistant has prepared a funding application with Claude. All the final checks have passed. The assistant asks whether it can simply go out, since Tom is busy.

Under the grant-rfp-writer skill in Anthropic's Small Business plugin, it cannot go yet. After the seven-point pre-submission check, the skill requires the owner to approve the submission explicitly. A clean checklist is followed by that approval and does not replace it.

To approve, Tom sees four things: what is going, to whom, by when, and what it commits the organization to. The skill breaks that last item into three commitments: the certifications, the delivery obligation, and the reporting that follows a win. The certifications carry weight because, on a federal application, the certification page states that the submission is true and complete.